**Where did the `anthropic-skills:` prefix go on my synced skills?**

*My skills from claude.ai used to be listed in Claude Code as `anthropic-skills:<name>`. Now most show just a short name, but one still has the long form. Did the sync break?*

This matches a display change in Claude Code 2.1.281 (September 23, 2026). The release improved four places to show skills synced from claude.ai by their short name instead of `anthropic-skills:<name>`: the `/` menu, `/skills`, `/context` and the Installed list in `/plugin`.

The short name appears only when no other command uses it. For the skill that still carries the prefix, check whether another command already has the same short name, because the shorter display doesn't apply in that case.